`tunnel-tls` is the Kubernetes Secret that gives your server certificate to the proxy of a Claude Enterprise MCP tunnel under the "Your own server certificate" option. Before deploying, add the certificate authority (CA) to the tunnel with an Owner, check the server certificate, and continue only if it passes. Then replace the `certificates` block in `values.yaml` and create the Secret from the directory that holds both files.

```yaml
certificates:
  serverCertSecret: tunnel-tls
```

```bash
kubectl -n mcp-tunnel create secret generic tunnel-tls \
  --from-file=tls.crt --from-file=tls.key
```